Fifteen percent is the figure Claude for Manufacturing uses for flagging variances when a plant has put off picking its own. The plugin keeps the origin of that number visible in two places: the profile entry reads "15% - default, not plant-set", and each flag raised against it carries the same disclosure. The setting concerned is the variance flag threshold, part of the machining data in the plant's config profile.